**Q: I think `pdftoppm` can render only part of a PDF, say pages 2 through 5. True? And what do its flags mean?**

True. The docx skill in the resume-generator demo of anthropics/claude-agent-sdk-demos uses `pdftoppm` to convert PDF pages to images and gives this example, which converts only pages 2-5:

```bash
pdftoppm -jpeg -r 150 -f 2 -l 5 document.pdf page
```

The `-f N` option sets the first page to convert and `-l N` sets the last. With `-r 150` the resolution is 150 DPI, adjustable to balance quality and size. The `-jpeg` flag outputs JPEG, and `-png` outputs PNG instead. The final argument, `page`, is the prefix for the output files.